Overnight, Claude in a ski resort's engineering channel gained access to a new scratch project and lost access to the lift-ticket service. Nobody had edited the config file, which the nightly sync sent as usual.

The service's repository had been renamed, and the scratch project took its old name. The sync uses Update Bundle Repositories in the Claude Tag API (beta, Claude Enterprise only), where a Bundle holds the repository access attached to Slack channels or workspaces. The API refuses a former name with some exceptions, for example when the Bundle already stores the new name. When it does accept a name that another repository or GitHub organization has taken, two things happen: the new holder gets the access, and the renamed repository or organization is removed if the request omitted it.

Read the current lists with Get Bundle Repositories, which returns GitHub's present names, and merge before sending.